Weekends use up response time in the Enterprise Frontier Safeguards beta, because the deadline for a Safety Case (a potential policy violation sent for your team's review) is 7 calendar days. The count begins when Anthropic sends the case, even if your team notices it later. Missing the deadline means that Anthropic closes the case with no valid response, and leaving a case unanswered may lead to suspended access. To find the starting time, read the Safety Case's `created_at` value.